# Design note: a report-writing Skill without scripts

This Agent Skill, a `SKILL.md` file with supporting documents for Claude to read, produces two kinds of analysis report. It contains no code.

**Routing.** The Skill opens with a conditional workflow, meaning that Claude first identifies the task type and is then sent to a named workflow. A document Skill might branch on creating versus editing. This one branches on recurring versus exploratory reports.

**Recurring reports use a strict template.** Their format is fixed, so the wording is firm and the structure is complete.

````markdown
ALWAYS use this exact template structure:

```markdown
# [Analysis Title]

## Executive summary
[One-paragraph overview of key findings]

## Key findings
- Finding 1 with supporting data

## Recommendations
1. Specific actionable recommendation
```
````

**Exploratory reports use a flexible template.** Adaptation helps here, so the same headings are introduced with "Here is a sensible default format, but use your best judgment based on the analysis:". Placeholders read "[Adapt sections based on what you discover]" and "[Tailor to the specific context]". A last line asks Claude to adjust sections as needed for the analysis type.

**Checking.** With no script to run, `STYLE_GUIDE.md` acts as the validator, and Claude checks by reading it and comparing. After drafting, Claude reviews for consistent terminology, standard example format and required sections. It records each issue with a section reference, revises and reviews again, finalizing only when all requirements are met.

**Growth.** Both workflows currently fit in `SKILL.md`. If they become long or complicated, the plan is to move them to separate files and tell Claude which one to read for the task at hand.